An IT administrator at an electronics assembler has been asked to add a tool that links Claude to the company's manufacturing system, and he wants to know what pieces come with it and which address it talks to. The MRPeasy plugin, listed in the Claude plugin marketplace, includes two components. The first, Mrpeasy, connects to app.mrpeasy.com. The second, mrpeasy-data, is for any question, analysis or report that uses data from a connected MRPeasy account. Together they give read-only access to the MRPeasy manufacturing ERP through MRPeasy's MCP server. The administrator can note both component names, Mrpeasy and mrpeasy-data, and the host app.mrpeasy.com, then add the plugin with the listing's "Add to Claude" button.